**Deriving CPython repr semantics once**

If each file translated during fan-out works out CPython's repr behavior on its own, the same semantics get derived repeatedly. To prevent that in the TypeScript port of toml 0.10.2, one shared helper was proposed, specified by quote-selection rules plus an escape table and tested against verified control-character vectors, which included inputs like these:

```
'\x01'   '\x1b[31m'   '\x00'   '\x7f'
```

The helper would be `_repr`, the `%r` emulation already written for the rulebook-guided Translation A. The proposal is Amendment 10 of the run1-toml difference report in Anthropic's code-migration-kit-with-claude-code repository.